An order recorded in a storefront such as Shopify and its settlement in a payments tool such as PayPal could be mistaken for two sales. Anthropic's Small Business plugin treats them as one: the owner names a source of record for revenue, and the remaining connector contributes timing, fees or stock. Two connected ledgers are handled similarly, with both read, totals taken from the one named as source of record, and no adding together. Both rules appear in the plugin's connector map, `connector-map.md`.